**Reading Zoom's Classic OAuth Scope List**

The Zoom plugin in Anthropic's knowledge-work-plugins GitHub repository lives at `partner-built/zoom-plugin` and is a Claude plugin for planning, building and debugging Zoom integrations. One of its reference files, `skills/oauth/references/classic-scopes.md`, catalogs Zoom's classic OAuth scopes, the named permissions that a Zoom app requests. The file credits https://developers.zoom.us/docs/integrations/oauth-scopes/ for its content. Scopes are grouped by category, and each entry gives the scope name, a one-line description and a list of associated APIs.

Three small categories show how the entries work. The category Special holds two scopes, `app:deeplink:write` and `app:deeplink:write:admin`. Each is described as "Generate an app deeplink", and each is associated with a single API of the same name.

The category Special&ChatBot also holds two scopes, but their descriptions differ. The scope `app:notification:read` is for viewing chat app notifications, and `app:notification:write` is for viewing and managing them. Despite the read and write names, both entries list the same API, "Send app notifications".

Survey Management follows a similar pattern with a longer list. Its scopes are `survey:master` and `survey:read:admin`, both described as "View survey information". The four APIs under each are identical: Get surveys, Get survey info, Get survey instances and Get survey answers.

In all three categories, two differently named scopes map to one shared set of APIs, so the API list alone does not distinguish the members of each pair.